Deciding whether to raise a paused session's budget is easier with the final cost in hand, and Claude Managed Agents delivers that cost on the event stream. When a session hits its spend cap, it goes idle with a `session.status_idle` event reporting `budget_reached`. The event directly ahead of that idle holds the final cost, and its type is `session.usage`.